Before relying on persistent memory in a `self_hosted` Claude Managed Agents environment, check the platform and then the worker. Memory stores (public beta, text documents kept across sessions) are not available on self-hosted environments on Claude Platform on AWS or Claude Models on Google Cloud (Anthropic managed). Elsewhere, some process has to download each attached store and keep the local copy in sync, and the `ant` CLI worker does not mount stores. The job falls to the SDK worker available in Python, TypeScript and Go, `EnvironmentWorker`.